Martin, a paralegal, wants the Claude app on his computer to work with his browser. He opens the app's settings to switch that on and finds that the toggle for it isn't active.

The toggle in question is the Claude in Chrome toggle, found in the Connector settings of the Claude Desktop app. When it isn't active, the fix is on the desktop side: Martin should restart Claude Desktop or update it. This differs from the general first step for connection trouble between the Chrome extension and Claude Desktop, which is to restart or update the extension. An inactive toggle calls for restarting or updating the desktop app. Claude in Chrome requires a paid plan (Pro, Max, Ultra, Team, or Enterprise).